**For a tutoring app: will Claude fire up the sandbox for "7 times 8," or only for harder math?**

Only for the harder material. When a Claude API request to a supported model such as `claude-opus-5-6` includes the code execution tool, simple arithmetic gets a direct answer, and so do well-known math facts and simple unit conversions like meters to kilometers. Claude turns to code for non-trivial math, which means large numbers, calculations with many steps, or results where precision matters. A student asking for a 30-year compound interest schedule is asking for that kind of work, while "7 times 8" is not. Your interface should therefore expect both kinds of reply. If a lesson needs the computation run for a borderline problem, request it explicitly in the prompt.